`session.error` explains why a Claude Managed Agents (beta) session is staying idle on `retries_exhausted`, the stop reason for an agent turn that failed on an error. Find the one that arrived before the idle and fix the cause it reports. From there you have a choice. You can send a `user.message` to the session, or you can read the `result` of each workflow run yourself. A workflow run is the execution of a multi-agent program that the agent wrote.